Reusing a container maintains state across requests in programmatic tool calling. A container is the code execution sandbox in which Claude's scripts run and call the developer's tools, and on the Claude API the feature needs code execution tool version `code_execution_20260120` or later. The practice applies when making multiple related requests: keep them on the same container. Monitoring container IDs is the way to verify that reuse is happening properly.